About 2 percentage points of swing is the threshold below which a model parameter is reduced to a row in a table instead of receiving a section of the report. More generally, a parameter's share of the words should roughly track its swing in the tornado, so parameters that move the forecast more get more text. This test is offered by the report style guide of Clinical Trial Forecast, a skill in Anthropic's anthropics/life-sciences repository that estimates a trial's probability of success.